`--remove-session-state` is a flag for starting a runner in a self-hosted environment, where Claude Tag sessions can leave files such as a local transcript and uploaded files. With the flag, the runner deletes most of what a session left behind when that session ends. Two things remain: the copy of Claude's memory and the repository clones that the runner reuses. Those still have to be deleted by hand.